**Can my TypeScript driver's screenshot method just return a base64 string, and the pointer method an `[x, y]` array?**

Both return objects. In the Anthropic TypeScript SDK's beta computer toolset, `screenshot` resolves to a `BetaScreenshotResult` with `data` and `mediaType`, and `cursor_position` resolves to a `BetaComputerCursorPositionResult` with `x` and `y`:

```typescript
protected override async screenshot(
  ctx: BetaToolsetCallContext,
  input: BetaComputerScreenshotInput
): Promise<BetaScreenshotResult> {
  return { data: await this.display.pngBase64(), mediaType: "image/png" };
}

protected override async cursor_position(
  ctx: BetaToolsetCallContext,
  input: BetaComputerCursorPositionInput
): Promise<BetaComputerCursorPositionResult> {
  const { x, y } = await this.display.cursor();
  return { x, y };
}
```

`this.display` is your own desktop wrapper. The image you return also defines the coordinate system: on supported models such as `claude-opus-5-6`, the points Claude sends are pixel positions in that screenshot.